Your own worker, written against the Environments Work endpoints for self-hosted Claude Managed Agents (beta), does what the SDK workers do. It acknowledges each work item, sends heartbeats and downloads the agent's skills, among other duties. It runs only the tool calls that the session's permission policy allows. Each result goes back as a `user.tool_result` or `user.custom_tool_result` event. At the end, the worker stops the item.